**Q: In a SMART EHR launch, the patient ID comes back along with the access token, so I don't need a separate call for it. Correct?**

Correct. The `smart-auth.md` reference in the `fhir-developer` skill of Anthropic's Claude for Healthcare plugin shows how the SMART on FHIR EHR launch ends. The authorization server redirects to your app with `code` and `state`. Your app then POSTs `grant_type=authorization_code`, `code`, `redirect_uri` and `client_id` to the token endpoint as `application/x-www-form-urlencoded`. The response holds the token fields plus launch context such as `patient` and `encounter`:

```json
{
  "access_token": "eyJ...",
  "token_type": "Bearer",
  "expires_in": 3600,
  "scope": "launch patient/Patient.rs patient/Observation.rs",
  "patient": "123",
  "encounter": "456"
}
```

This sample requested the `launch` scope, which provides that EHR context.